The server in the copilot-kit-ag-ui quickstart, a Claude Managed Agents finance assistant, finds its agent and environment in `claude-lock.json`, which `ant apply agents environments` writes. Without that lockfile it falls back to `ANTHROPIC_ENVIRONMENT_ID`, `ANTHROPIC_AGENT_ID` and `ANTHROPIC_AGENT_VERSION`. If the command was never run in the directory and those three variables are also unset, the server has neither, and at boot it reports `No agent configured`.